Stuck on a delayed train, an event planner realizes she will miss the start of her next meeting and has not looked at her inbox all day. She would rather say what needs doing than tap through several apps. Since the July 23, 2026 update, voice mode in the Claude apps can act in the tools a user has connected. Anthropic gives three examples. A user can ask Claude to push a meeting on Google Calendar by 30 minutes, turn a conversation about a client pitch into a one-pager in Canva, or summarize the emails received that day and draft responses to the most critical ones. Claude asks for permission before using a connected tool. The planner needs a paid plan to reach both calendar and email, since the Free plan includes one connected tool.